Resuming a Claude Code conversation ordinarily reuses the session ID that it already had. Someone who wants to pick up from an earlier conversation but work under a different, newly created ID adds `--fork-session` to the command. It pairs with either way of returning to a conversation from the CLI, `--resume` or `--continue`. For a session whose ID is `abc123`, the invocation looks like this:

```bash
claude --resume abc123 --fork-session
```